WRTN, a consumer AI aggregator in South Korea and Japan, is credited with three results in Anthropic's customer case study on its use of Claude. It served 4.5 million monthly active users. It provided AI interactions in traditional Korean across entertainment, companionship and productivity use cases. The case study also said that WRTN was rapidly closing the gap with larger competitors in the Asian market.